**Does plugin analytics tell me which marketplace a plugin came from?**

*I see `plugin_name` in the rows, but I'd like the marketplace too. Is there a field for that, or do I need another call?*

There is a field for it in the same row. The Claude API's beta Get Plugin Usage endpoint (`GET /v1/organizations/analytics/plugins`) returns `qualified_plugin_name`, which combines the plugin name with its marketplace name. An example value is `serena@claude-plugins-official`, where `serena` is the plugin and `claude-plugins-official` is the marketplace. The value is a string when known and null when it isn't, so some rows will give you only the plain `plugin_name`.